# Troubleshooting web access in Claude Managed Agents

The prebuilt toolset in Claude Managed Agents, `agent_toolset_20260401`, has two web tools. `web_search` finds pages, and `web_fetch` reads a URL. Their reach depends on the agent config and on the environment, which is the sandbox config that a session runs in.

**The agent browses the web although nobody asked for it.**
Check whether the toolset is declared as just `{type: agent_toolset_20260401}`. That form enables all eight tools, web tools included. Add explicit entries (YAML notation):

```yaml
configs: [{name: web_fetch, enabled: false}, {name: web_search, enabled: false}]
```

**The agent cannot read a URL that the job requires.**
The `web_fetch` entry may still be disabled. Set it to `enabled: true`, and leave `web_search` off if the job never has to discover pages:

```yaml
configs: [{name: web_fetch, enabled: true}, {name: web_search, enabled: false}]
```

**A web tool is enabled but returns nothing.**
Look at the environment's `networking` setting. Under `limited`, the web tools reach only the hosts in `allowed_hosts`, and with no hosts listed they return no page or search result. When the sites are known ahead of time, enter them in two places: the tool's `allowed_domains` and the environment's `allowed_hosts`.

**The web tools reach sites well outside the job.**
`limited` is the only networking choice that restricts `web_search` and `web_fetch`. Switch to it and list the hosts, and add the known sites to the tool's `allowed_domains`.

**The sandbox itself can reach a host added for a web tool.**
This is expected. A host in `allowed_hosts` is opened to the sandbox as well as to the web tools.